`injectionLocation` in Java and PHP, `InjectionLocation` in C# and Go, and `injection_location` in Python and JSON all name one optional object on an `environment_variable` vault credential in Claude Managed Agents (beta). Such a credential gives the sandbox an opaque placeholder that is swapped for the real secret as a request leaves. The object goes inside `auth`, next to `networking`, and holds two booleans: `header` for request headers and `body` for the request body. C# and Go capitalize them as `Header` and `Body`.

```json
{"injection_location": {"header": true, "body": false}}
```